# Worked Example: Committed Claude Code Settings for One Package

A monorepo has three packages, `api`, `web`, and `shared`, each with a CLAUDE.md instruction file, plus a CLAUDE.md at the root. The API team wants every developer who starts Claude Code in `packages/api/` to get the same sparse paths, sibling access, and exclusions. They commit this file as `packages/api/.claude/settings.json`:

```json
{
  "worktree": {
    "sparsePaths": [
      ".claude",
      "packages/api",
      "packages/shared"
    ],
    "symlinkDirectories": [
      "node_modules"
    ]
  },
  "permissions": {
    "additionalDirectories": [
      "../shared"
    ],
    "deny": [
      "Read(./**/dist/**/*)",
      "Read(./**/build/**/*)"
    ]
  }
}
```

Everything the area needs is written here in full, because a subdirectory's `.claude/settings.json` has to be self-contained. It is not layered on top of a root settings file.

With the file in place, a session started in `packages/api/` behaves as follows. Claude can read and edit `packages/shared/` through `additionalDirectories`. The `Read` deny rules block reads of build output under `dist/` and `build/`. The `sparsePaths` list limits what is checked out when Claude creates a worktree, so each one holds `.claude/`, `packages/api/`, `packages/shared/`, and root-level files. Worktree sessions do not load this file, so the deny rules also need a copy in the root `.claude/settings.json`.

The team leaves out `claudeMdExcludes`, the setting that excludes CLAUDE.md files for unrelated packages. From this starting directory, Claude loads the root CLAUDE.md and `packages/api/CLAUDE.md` and already skips `packages/web/CLAUDE.md`. A developer who also starts sessions from the root can add `claudeMdExcludes` to the root's `.claude/settings.local.json`.